A new supervising attorney inherits a small clinic where nobody ever kept a single list of open matters, and he hopes software can produce end-of-term transition memos anyway. The `/semester-handoff` skill in the legal-clinic plugin of Anthropic's claude-for-legal repository does not generate handoffs from scratch without clinic data. It needs the active case list as input. When a clinic has no central list, the skill tells Claude to ask for one ("Ask for it. Don't guess.") and to surface the missing list as a blocker rather than inventing cases. The attorney's next step is to compile the list of active cases and supply it. With that input, the skill can map outgoing students to incoming ones and write a memo for each case.